**Q: I'm new to legal tech. Once a firm sends its demand, does EvenUp see anything left for AI to do?**

It does. A demand is the document in which a personal injury firm asks for compensation for its client, and EvenUp regards it as one stage of a longer case. Emre Yamangil, EvenUp's Principal Machine Learning Engineer, put it this way in Anthropic's customer case study: "The case doesn't end when the demand goes out, and neither does the opportunity to save a firm time on it." One California firm in the study shows such later work. After filing suit, it sharpens arguments into mediation briefs with AI Drafts, EvenUp's Claude-supported drafting product.